A designer wants to watch her bot dig for diamonds, but the browser tab that should show the game world is a flat sheet of blue.

Agent Battle, the Minecraft workshop on Claude Managed Agents in anthropics/cwc-workshops, serves a viewer at `:8088/view`. Its `/cwc-fix` command attributes a blank blue viewer to a y<0 bug in prismarine-viewer. The repair runs a patch script from the `bot` folder and then restarts the stack:

```bash
(cd bot && node patch-viewer.cjs) && ./setup.sh --restart
```

One step remains after the restart: a hard refresh of the browser, with Cmd-Shift-R or Ctrl-Shift-R depending on the keyboard. The command lists the patch, the restart and the refresh together as the fix, in that order.